The ib-check-deck skill, the investment banking deck checker in Anthropic's Pitch Agent plugin (repository anthropics/financial-services), runs in two environments and tells Claude to identify which one it is in before starting. In the PowerPoint add-in, Claude reads from the live open deck. In chat, it reads from the uploaded `.pptx` file. The skill is read-and-report only and makes no edits, so the workflow is identical in both places.